**Where a worktree session is, and where it came from**

During a Claude Code worktree session, a status line script (the command whose output fills the bar at the bottom of Claude Code) can show both the present location and the starting point. The earlier directory is `worktree.original_cwd` and the earlier branch is `worktree.original_branch`. The present worktree is described by `worktree.name`, its absolute `worktree.path`, and `worktree.branch`, with a value like `"worktree-my-feature"`. Both branch fields are absent for hook-based worktrees, and outside a worktree session the stdin JSON doesn't carry these fields.